If my Managed Agents session on Amazon Bedrock has no sandbox running, does posting an event start one? And what if I just send an interrupt?

In most cases the request attempts it. A Send Events request in Claude Managed Agents on Amazon Bedrock, `POST /anthropic/v1/sessions/{session_id}/events`, tries to start the session's sandbox when none is running. The exception is a request made up entirely of `user.interrupt` events, which does not trigger that attempt.

The exception depends on the request holding only interrupts. If a `user.interrupt` event is sent together with an event of another type, the request is no longer interrupt-only, and it tries to start the sandbox if none is running. Trying does not guarantee success, because the sandbox may still fail to start.